**Which side is already connected?**

A link attempt in Claude Platform OAuth linked billing, a beta feature, can conflict with an existing link in two ways. If the app sent a user profile that is tied to a different Claude organization, `error_description` opens with `This user profile already has an active connection`. If the chosen organization is tied to the app by a different profile, it opens with `This organization already has an active connection`. Both conflicts share one error code, `user_profile_already_linked`.